**`create_manual_run` and `update_manual_run` in TestDino**

`create_manual_run` and `update_manual_run` are the TestDino tools that the `testdino-manual-runs` skill names for run-level metadata changes. The skill, part of the TestDino plugin, puts them at step 4 of its preferred flow: "Use `create_manual_run` or `update_manual_run` for run-level metadata changes." They concern the manual execution run as a whole. Changes to an individual case inside a run go through a different tool, `update_run_test_case`.